The grant-rfp-writer skill in Anthropic's small-business plugin warns that registration with SAM.gov and several agency systems takes days to weeks. It therefore has portal status checked during the go/no-go, the decision on whether to bid, before the go decision is made. When registration will not complete in time, the outcome is a no-bid, with a note to register now for the next cycle. The skill's bad example drafts for three weeks and begins portal registration two days out.